Setting `stable_subject: true` in an `auth.issuers` entry is a confirmation from the operator of a self-hosted Claude Managed Agents server, and the server does not verify it. It states that the identity provider never changes a person's value of the claim named by `subject_claim` and never hands that value to someone else. The field matters only when `subject_claim` is something other than `sub` or `oid`. In that case the default, `false`, leaves `actor_sub` and `actor_iss` out of agent tokens, the tokens of the agent identity feature.